After cleaning up credentials for a retired quiz-generator product, an administrator runs a check script that expects removed entries to vanish from the list. The script reports failure, because the key that was deleted an hour ago is still in the results.

That result is normal for the Claude Admin API, which manages an organization. A deleted Developer API key continues to appear in List API Keys, marked `status: "archived"`. The script should read each key's `status` rather than test for presence:

* `"archived"`: what a deleted key shows. Deleting is permanent.
* `"inactive"`: what a disabled key shows. Disabling can be undone with **Re-enable** in the Claude Console, unless **Allow creating new API keys** is turned off.
* `"active"`: what a key shows after it is re-enabled.

For the retired product's key, the check passes when the value is `"archived"`.